A yoga studio owner would like Claude's help with some parts of her bookkeeping but does not want to open up everything at once. She asks whether access is all or nothing. For the SuperBooks connector, which lets Claude work on books kept in SuperBooks, it is not. According to the SuperBooks listing in the Claude marketplace, every connection goes through OAuth, an authorisation flow, with per-scope consent. A scope is a slice of permission, and she agrees to each one. The listing adds that "a tool whose scope you did not grant is never offered". To limit what Claude can reach, she grants only the scopes that she wants when connecting, and tools belonging to the others are not offered.